**An `oauth` object without `clientId`**

`oauth.clientId` determines what else a bring-your-own-client `oauth` object may contain in `managedMcpServers` for Claude Desktop on 3P (third-party). Without it, the object may set only `scope`, `appendOfflineAccess` and `additionalRedirectReferrerHosts`, and the app registers a client automatically. Setting any other bring-your-own-client member while `clientId` is missing causes the app to drop the whole server entry.